Both `/context` and large file reads in Claude Code rely on token counts. For sessions behind a Claude apps gateway on Amazon Bedrock, version 2.1.295 improved how those counts are obtained: the gateway dropped the one-token model request in favor of an AWS API. `bedrock:CountTokens` must be granted in order to use it, and the API is called CountTokens.